The Connectors directory is the list of Claude connectors that Anthropic and other providers offer. A connector links Claude to an outside app or service so Claude can find information and take actions there. The directory's address is https://claude.ai/customize/connectors. In the Claude desktop app, the route is **Customize** in the sidebar, followed by **Connectors**. If the sidebar shows **Plugins** instead, the user selects **Plugins**.